**MCP tool annotations**

Annotations on an MCP tool are hints for clients, which might use them to auto-approve read-only tools or to confirm destructive ones. They never change how the MCP TypeScript SDK runs the tool. The mcp-builder skill's v2 guide lists four. `readOnlyHint` is set to `true` when the tool does not modify anything, and `destructiveHint` when it may delete or overwrite data. `idempotentHint` is `true` when the tool can be repeated with the same arguments with no extra effect, and `openWorldHint` when it talks to an external system, as most API tools do.

```typescript
annotations: { readOnlyHint: true }
```